**Q: Can `marketplace.json` in our Claude org marketplace point at private repos elsewhere?**

Only in three cases. On Claude Team and Enterprise plans, sync can fetch a private `github`, `url` or `git-subdir` source outside the connected repository when it is:

1. A github.com repository with the same owner as the marketplace repository.
2. A repository on your organization's GitHub Enterprise host with your GitHub Enterprise App installed on it.
3. A `url` or `git-subdir` source on the marketplace repository's GitLab host (on gitlab.com, also under the same top-level group or user namespace).

For a marketplace on a personal GitHub account added on or after December 10, 2026, a private github.com source must also be in the marketplace repository itself. Otherwise the plugin is skipped with an error beginning "This plugin is in a private repository of a personal GitHub account."